**Stream instead of polling to track a workflow run**

To watch the progress of a workflow run in Claude Managed Agents (beta), use the session's event stream and avoid repeated polling. A run executes an agent-written program in the background, so it is tempting to list its threads and events in a loop. Each such call, whether it retrieves or lists the session, a thread, or events, is counted against a rate limit that the organization already has: the read limit for Managed Agents endpoints.